# Who holds a session transcript in Claude Managed Agents

A transcript is a session's history. Who stores it depends on who runs the Claude Managed Agents server.

## When you run the server

In self-hosted Claude Managed Agents, you operate the server, its database, and the sandboxes, and you store the transcripts. The server places session history in your database along with agents and sessions. A database isn't set up by default. Without one, the data exists only in the server's memory and is erased at restart.

With a database, a session persists until you delete it. No age limit removes it, even after archiving. An API delete clears the session and its history while the server holds on to the session's ID, and the server can refuse a delete for a running session.

Storing the transcript yourself doesn't keep the conversation inside your network. Model calls carry it to the inference provider, the service that answers those calls. If that provider is the Claude API, the data retention agreement and settings that your organization has with Anthropic govern the calls. An organization with a legacy zero data retention (Legacy ZDR) arrangement gets the same coverage for them as for its other calls to the Messages API.

## When Anthropic runs the service

If Anthropic runs Claude Managed Agents, Anthropic stores the transcripts until you delete them. Self-hosted sandboxes belong in this category despite the name, since you host the sandboxes alone and Anthropic runs everything else. Transcripts that Anthropic stores this way fall outside Legacy ZDR.